**Q: Prerequisites for turning on console sign-in for Claude for Microsoft 365? We use Bedrock with a custom base URL, if that matters.**

It matters: custom Bedrock base URLs aren't supported, and neither is Bedrock Mantle. Beyond that, check these account and provider conditions before you turn on sign-in from the add-in through the Enterprise Admin Console:

- You hold the Owner or Primary Owner role in the organization.
- The people who will use the add-in in Excel, PowerPoint, Word, or Outlook are members of that organization.
- The Connection page under Desktop 3P has been saved.
- Your provider meets the add-in's requirements.

The network also has to allow the domains that the add-in needs, and a gateway has its own authorization header and CORS conditions.